**Q: Is there a required format for what goes inside a Claude Code skill? I've written a few and they're all over the place.**

No format is imposed. A skill's `SKILL.md` file can hold any instructions. A useful guide is to ask how you want the skill to be invoked, because that question tends to sort content into two types.

Reference content is knowledge that Claude applies to the work in progress, such as conventions or a style guide. It runs inline, next to the conversation. Task content is a set of step-by-step instructions for one specific action, such as a deployment or a commit. People often want to start those actions themselves by typing `/skill-name`, and they add `disable-model-invocation: true` to the frontmatter so Claude doesn't trigger them automatically.